A site reliability engineer named Tomás wanted a colleague's workspace to report its traces to the shared monitoring target. He put the workspace on the target's list, and its data stopped arriving.

The call he made was Add a Telemetry Destination Workspace, a beta endpoint of the Claude API: `POST /v1/organizations/telemetry_destinations/{destination_id}/workspaces/{workspace_id}`. A telemetry destination receives spans, meaning trace records, from the workspaces that it covers. What adding a workspace does depends on the type of the destination's list:

- With an `include` list, the added workspace's spans start going to the destination.
- With an `exclude` list, the added workspace's spans stop going to the destination.

Tomás's destination used `exclude`, so his call switched the workspace off. Before adding anything, he now confirms which of the two types the destination's list has.